# Troubleshooting: advisor tool requests rejected on Fable, Mythos and Sonnet 5.5 executors

This entry covers the Claude API advisor tool (beta `advisor-tool-2026-03-01`). The executor is the top-level `model` of the request, and the advisor is the `model` inside the tool definition.

## Symptom: a 400 with a `claude-fable-5-2` or `claude-mythos-5-2` executor

Only two advisors are valid here, `claude-mythos-5-2` and `claude-fable-5-2`. Everything else fails with a 400, including `claude-fable-5-1` and `claude-mythos-5-1`. If you upgraded the executor from 5.1 and left a 5.1 advisor in place, upgrade the advisor too.

## Symptom: a 400 with a `claude-fable-5-1` or `claude-mythos-5-1` executor

Check that the advisor is one of four models: `claude-mythos-5-2`, `claude-fable-5-2`, `claude-mythos-5-1` or `claude-fable-5-1`. No Opus, Sonnet or Haiku model is among them.

## Symptom: a 400 with a `claude-sonnet-5-5` executor

Claude Opus 4.8, Opus 4.7, Opus 4.6, Sonnet 5 and Sonnet 4.6 are refused as advisors. Choose from `claude-mythos-5-2`, `claude-fable-5-2`, `claude-mythos-5-1`, `claude-fable-5-1`, `claude-mythos-5`, `claude-fable-5`, `claude-opus-5-6`, `claude-sonnet-5-6`, `claude-opus-5-5`, `claude-opus-5` or `claude-sonnet-5-5`. All of these return their advice encrypted, as `advisor_redacted_result` content. An advisor that requires data retention, such as Claude Opus 5.6, also causes a 400 when the organization does not meet that requirement; use `claude-opus-5-5` there.

## Symptom: the pair is valid, but the request forces the advisor call

Forced `tool_choice` is rejected by every executor named above: `claude-fable-5-2`, `claude-mythos-5-2`, `claude-fable-5-1`, `claude-mythos-5-1` and `claude-sonnet-5-5`. The same holds for `claude-opus-5-6`, `claude-sonnet-5-6` and `claude-opus-5-5`. Remove the forced choice and ask for the consultation in the prompt, for example: "Consult the advisor before you commit to a plan."